# Conversation compaction in the Anthropic Ruby SDK tool runner

Compaction replaces earlier messages of a conversation with a summary. Under the `compact-2026-09-04` beta, the developer chooses the moment. A request that carries the `compaction` param comes back with a single `compaction` block, and that block then takes the place of the messages it summarizes.

The Ruby SDK's auto-looping tool runner (beta, created with `client.beta.messages.tool_runner`) sends many requests in a loop, so the `compaction` param can't be set on it: every request would compact again. The runner offers `#compact_before_next_turn` instead. It doesn't turn the beta on for you, so create it with `betas: ["compact-2026-09-04"]`.

## What happens after the call

Calling `#compact_before_next_turn` schedules the compaction and does nothing more at that moment. The sequence is:

1. The current turn finishes, tool calls included. A turn that was paused with `pause_turn` is resumed and completed first.
2. The runner asks the API for a summary.
3. The runner replaces its messages with the compaction response.
4. The loop carries on.

When the API returns no summary, step 3 doesn't happen. The runner prints a warning and the messages stay as they were.

## How your code sees it

No special callback exists in this flow, because the compaction response is delivered as an ordinary message. `#each_message` and `#each_streaming` yield it to their blocks, and `#next_message` returns it. One difference from a normal turn concerns the iteration limit: the compaction response isn't counted towards `max_iterations`.